**"Counts toward": how Claude Academy assigns an enrollment**

"Counts toward" describes the organization or personal account that a Claude Academy enrollment is tied to, and the Admin API lists those tied to your organization. The earlier of two events settles it. Enrolling on Claude Academy ties the enrollment to whatever the member was signed in to at that moment. Bringing the course over from Skilljar, the former course site, ties it to the account in use when the member first brought courses over. Later arrivals from Skilljar can count toward your organization too, if any of those earlier courses does.